Elena writes technical documentation and uses a skill that scans a large repository for outdated examples. She would like to keep asking Claude about a different page while the scan proceeds, and she switches between her terminal and VS Code during the day.

In Claude Code, a skill with `context: fork` runs in its own subagent, and that subagent can run in the background. She keeps working, and the result arrives in her conversation when it completes.

Where she invokes the skill matters. In an interactive terminal session, the subagent runs in the background by default. In the VS Code extension's chat panel or the Desktop app, it can run either in the background or in the turn that invoked the skill. For background running by default, Elena launches the scan from the terminal and leaves `background: false`, which makes Claude Code wait, out of the frontmatter.